Rillet lets a company put AI agents to work on its accounting close. The agentic ERP's Claude Marketplace listing says the agents execute multi-step accounting workflows, and it gives a range running from bank reconciliations and accruals to flux analysis. This work comes with human review and approval.